**Annotated listing: every argument in a PowerPoint Skill call**

Below is one full Python SDK call to the Claude Messages API that asks for a presentation, with `client` already configured. Notes on each argument follow it.

```python
response = client.messages.create(
    model="claude-opus-5-6",
    max_tokens=16000,
    container={
        "skills": [{"type": "anthropic", "skill_id": "pptx", "version": "latest"}]
    },
    messages=[{
        "role": "user",
        "content": "Create a presentation about renewable energy with 5 slides",
    }],
    tools=[{"type": "code_execution_20260521", "name": "code_execution"}],
)
```

**`model`.** The value has to name a model that supports the code execution tool. This call uses `claude-opus-5-6`, with `max_tokens` set to 16000.

**`container.skills`.** Each entry describes one Agent Skill, a capability that gives Claude specialized expertise for a task such as creating documents. The entry here has three keys. `type` is `"anthropic"` because the Skill is Anthropic-managed. `skill_id` carries the identifier, and `"pptx"` is the one for PowerPoint. `version` is `"latest"`, which resolves to the Skill version published most recently.

**`tools`.** This list turns on code execution, a requirement for using Skills.

**`messages`.** The prompt describes the deliverable and never names the Skill. On receiving it, `claude-opus-5-6` matches the task to a Skill automatically. A presentation was requested, so it treats the PowerPoint Skill as relevant and loads that Skill's full instructions.

That loading step is the second level of progressive disclosure. At the first level, Claude knows only each Skill's metadata, meaning its name and description. Once the full instructions are loaded, Claude runs the Skill's code to create the presentation.